**Parser broke on `sources.instructions` for a Claude Tag Slack channel. Expected an object, got a list. Why?**

Instructions add up across settings levels, so more than one level can be responsible for them. In the beta Claude Tag API, the text from every level that sets `instructions` is joined, broadest first. For that reason `sources.instructions` on a Slack channel object is an array of `BetaClaudeTagSettingSource`, listing every contributing level, broadest first, in the order their text is joined. When no level contributes, the array is empty.

With the channel as the only contributor, it looks like this:

```json
"instructions": [
  { "slack_channel_id": "slack_channel_id", "type": "slack_channel" }
]
```

The other entries in `sources` (`enabled`, `environment_id`, `guest_policy`, `model` and `reply_mode`) are each a single source or null.